**Reading `AnthropicServiceException` in the Claude API Java SDK**

`AnthropicServiceException` is the fallback for HTTP statuses that have no dedicated Java class. After catching it, compare `statusCode()` with the status you want, such as 402 for a billing problem. The error also offers `errorCode()` and `type()`. Neither returns a bare value: each gives back an `Optional`.

```java
try {
    // Claude API call
} catch (AnthropicServiceException e) {
    if (e.statusCode() == 402) {
        // billing or payment issue
    }
    e.errorCode().ifPresent(code -> System.out.println(code));
}
```